`create-agent-runtime` failed during deployment of the Long-Horizon Coding Agent demo (anthropics/riv2025-long-horizon-coding-agent-demo) with "ValidationException: Access denied while validating ECR URI". The AgentCore execution role had no read permissions for ECR, where the demo's Docker image is pushed, and the CDK stack does not add them automatically. The workaround in `LEARNINGS.md` is to add this inline policy to the role manually:

```json
{
  "Version": "2012-10-17",
  "Statement": [{
    "Effect": "Allow",
    "Action": [
      "ecr:GetAuthorizationToken",
      "ecr:BatchGetImage",
      "ecr:GetDownloadUrlForLayer"
    ],
    "Resource": "*"
  }]
}
```